**My understanding is that only the lead agent in Claude's orchestration mode example touches the shell, and the subagents just reason over text. Correct?**

That understates the exposure. In this Python example for the Claude API, the Workflow tool fans a task out to parallel subagents, and those agents also execute model-written bash commands directly on your machine with no sandbox. Several run at the same time: the constant `MAX_CONCURRENT = 10` sets how many. The verification wave, a second round of subagents that tries to refute the first results, is explicitly prompted to re-derive the claims with bash. Treat a run as multiple unsandboxed agents working in parallel. Use a directory and environment you are comfortable exposing, and add sandboxing before going beyond local experimentation.